Claude Code's `/ship` command, run in a terminal, responds to an ask rule on `git push` or a managed hook on shell commands according to the code host. On GitHub, `/ship` still commits and pushes your change. On GitLab, Bitbucket, and Azure DevOps, either of those configurations makes `/ship` leave the commit and the push to you.